Which API paths do the HIPAA and zero data retention (ZDR) statuses of Claude Managed Agents dreams cover? The statuses themselves are both negative: dreams, the research preview jobs that curate an agent's memory store, do not qualify for HIPAA, and they qualify for ZDR only in self-hosted Managed Agents under Legacy ZDR. Three endpoints are listed as applicable, one each for agents, sessions and environments: `/v1/agents`, `/v1/sessions` and `/v1/environments`.